**Q: I just installed `claude-agent-sdk` for Python. Do I have to connect and disconnect `ClaudeSDKClient` by hand every time I use it?**

No. In the Python Agent SDK, `ClaudeSDKClient` works as an async context manager, so an `async with` block handles the connection for you. Inside the block, send the prompt with `await client.query(...)` and read the reply by looping over `client.receive_response()`, which yields messages up to and including the `ResultMessage`. Because these calls are async, put them in an `async def main()` and start it with `asyncio.run(main())`:

```python
import asyncio
from claude_agent_sdk import ClaudeSDKClient


async def main():
    async with ClaudeSDKClient() as client:
        await client.query("Hello Claude")
        async for message in client.receive_response():
            print(message)


asyncio.run(main())
```

The class also has `connect()` and `disconnect()` methods for manual control.